Claude for PowerPoint picks up the conversation from Claude for Excel. When the user opens the deck after editing a financial model, Claude already knows which cells were changed in Excel. There is no need to explain the earnings print (the reported results) or the thesis again. A short request such as "build me the page" is enough to start the slide for the meeting.